**I tried to send my own chunks for Claude citations by setting the source type to `text` and putting an array in `data`. That's how it's done, right?**

No. A `text` source describes a plain text document, which the Claude API splits into sentences. Your own chunks need a custom content document: set the source's `type` to `content` and list content blocks in its `content` field. That `document` block sits in the user message beside a text block holding your question. In the Anthropic Python SDK:

```python
client = anthropic.Anthropic()

doc = {
    "type": "document",
    "source": {
        "type": "content",
        "content": [
            {"type": "text", "text": "Step 1: Unplug the unit."},
            {"type": "text", "text": "Step 2: Remove the filter."},
        ],
    },
    "title": "Cleaning steps",
    "context": "Context about the document that will not be cited from",
    "citations": {"enabled": True},
}

response = client.messages.create(
    model="claude-opus-5-6",
    max_tokens=1024,
    messages=[
        {"role": "user", "content": [doc, {"type": "text", "text": "What comes first?"}]}
    ],
)
```